**My RAG answers tend to run longer than my reference answers. In the Claude Cookbook's LLM-graded eval, did extra detail count against a response?**

Extra detail was not penalized as long as it did not contradict the reference. In the recorded end-to-end evaluation of the Claude Cookbook's retrieval augmented generation (RAG) guide, published July 2, 2024, the judge, Claude 3.5 Sonnet, compared each Generated Answer with a reference called the Correct Answer. It marked an answer `<is_correct>true</is_correct>` when the core substance matched.

One question asked about Anthropic's recommended embeddings provider. The Generated Answer identified Voyage AI and its domain-specific and customized models, then added specifics about Voyage AI's model offerings that the Correct Answer lacked. Claude 3.5 Sonnet noted that the additions contradicted nothing and passed the answer. An answer about tool use pricing passed on the same reasoning.